The `seps/` directory of the Model Context Protocol (MCP) specification repository is the single source of truth for all SEPs (MCP proposals) under SEP-1850, accepted on 2025-11-28. Each SEP file follows this path pattern:

```
seps/{NUMBER}-{slug}.md
```

`{NUMBER}` is always the number of the pull request that introduces the SEP file. Linking the SEP number to the pull request in this way eliminates manual bookkeeping of proposal numbers.